The Claude Code GitHub Action (anthropics/claude-code-action) lets users ask, as part of their request, that Claude run tests locally before it commits. One exception applies: this is not available on pull requests whose author does not have write access. Pull requests that come from forks have a further requirement, since they need the setting `allow_fork_prs: "true"`. For fork PRs, the action's Security documentation describes another way to get test results.